**A fictional on-call incident, from alert to resolution**

An on-call incident can be traced through five stages: an alert fires, someone investigates read-only, a root cause is found, a fix goes in, and the incident is resolved once metrics return to baseline. One made-up thread in Anthropic's On-Call Kit, a reference implementation for putting Claude in a team's incident channel, follows that sequence. A `runner-capacity` alert turns out to come from a node pool exhausted during release week, and scaling the pool fixes it. The thread is INC-2023.md, explicitly labeled fictional, and it sits with the other test-fixture incident threads under `test-fixtures/corpus/threads/` in the anthropics/oncall-kit repository on GitHub.